**Does the eval in the Claude Cookbook knowledge graph guide score edges too, or only nodes?**

The notebook's evaluation cell scores entities (nodes) only. Relations (edges) are also scored by the standalone script, which you run from the repo root:

```
uv run python capabilities/knowledge_graph/evaluation/eval_extraction.py
```

Read its relation numbers with one caveat. The script matches a relation on its (source, target) pair and ignores the wording of the predicate, the label that names the relation. An extracted edge linking the right two entities counts as a match whatever its label says, so the relation recall that the script reports is an upper bound.